**Q: I gather math-olympiad keeps its solver subagents off Python purely through the prompt, with nothing enforcing it. Is that so?**

Yes. The math-olympiad skill in Anthropic's anthropics/claude-plugins-official repository says the Agent tool cannot enforce tool restriction and subagents get the full tool set. It therefore requires a verbatim solver prompt, which begins:

```
NO COMPUTATION. Do not use Bash, Python, WebSearch, Read, Write, or any tool that runs code or fetches data.
```

A StructuredOutput or similar return-mechanism call stays allowed, because it reports work rather than doing it. The skill warns that omitting the prompt's first two paragraphs produces subagents that grind Python for 30 iterations and confidently get wrong answers. A pattern that fits n≤10 but fails at n=100, it says, is not a proof.